You can open an old Cowork project's chats and tasks and read them, yet Claude Desktop won't let you continue them. With an organization's own model provider and the project coordinator switched on, that is how an archived project behaves, even one you archived in an earlier version of the app. Its name, instructions, links, and memory survive archiving in own-provider deployments. To resume work, go to the Projects page, open the **Archived** tab, and choose **Unarchive**.